**Where can I use automatic retry of refused requests? Does it work with Managed Agents?**

*I heard Claude can retry a refusal on another model by itself. We use Managed Agents for one product and Google Cloud for another. Which of them gets it?*

You're describing server-side fallback, and it exists only on the Messages API. It is in beta on two platforms: the Claude API and Claude Models on Google Cloud (Anthropic managed). Your Google Cloud product qualifies if it calls the Messages API on that Anthropic-managed offering with a supported model.

Managed Agents doesn't have the feature. There you handle the refused turn as the "Refusals and fallback" documentation describes. For Messages API use on an unlisted model or platform, client-side fallback, where the SDK retries, is the alternative.